**No `fallback` block means my requested model answered, right?**

*My logging for the Claude API's server-side fallback beta marks a turn as "primary model" whenever `content` has no `fallback` block. A colleague says that's wrong.*

Your colleague is correct, and the reason is sticky routing. Once a fallback model has answered, later requests for that conversation that set `fallbacks` go straight to that model, and the requested model doesn't run.

A turn served this way contains no `fallback` block. Its `usage.iterations` has a `fallback_message` entry and no entry for the requested model. Your rule would credit that turn to a model that never ran.

Base the log on `usage.iterations` instead. With no `fallback_message` entry, the requested model answered. With one present, a fallback model ran, whether or not a block appears in `content`.